**Q: I've used a whole string of skills in one long Claude Code session. Will all of them still be there after it compacts?**

A: Some may not be. When Claude Code compacts the conversation, it re-injects the skills you invoked, but only up to a token budget shared across all invoked skills. If you have invoked many of them during the session, the oldest ones drop first.

Skills are the folders in `.claude/skills/` whose full body loads only on invocation. Anthropic describes this compaction behavior in its June 18, 2026 article on steering Claude Code, summarizing it as "Invoked skills re-injected up to a shared budget; oldest dropped first."